Retried Claude Managed Agents (beta) webhooks pass the SDK's freshness check, which rejects payloads more than 5 minutes old, because every attempt is stamped anew when it is signed. The stamp therefore dates the delivery attempt and not the event, whose time is in the payload's `created_at` field (`createdAt` in Java and PHP, `CreatedAt` in C# and Go). The header holding this per-attempt time is `webhook-timestamp`.